The build-connector skill in Anthropic's Small Business plugin lists what Claude should establish once it finds a vendor API. The auth method comes first: OAuth and tokens are fine, while password-only is a problem worth flagging. Rate limits determine whether a daily pull is viable. Claude also notes only the specific endpoints needed, whether writes are supported, and the changelog as context on reliability, skipping SDK docs, tutorials and marketing pages. The skill stresses checking early whether the business owner's plan includes API access, because that access is frequently gated to higher tiers.